**Spot the mistake: three Go fragments for the Claude Messages API**

Each fragment uses the Anthropic Go SDK and contains one flaw.

**Fragment A.** A follow-up in a conversation that loaded the `pptx` Agent Skill:

```go
Container: anthropic.MessageCreateParamsContainerUnion{OfString: anthropic.String(id)},
```

The variant is wrong for this conversation. `OfString` returns a lone container id and belongs to requests without skills. Where skills are in use, `OfContainers` loads them at the start and afterwards holds the container `ID` alongside the same `Skills`.

**Fragment B.** A request to extend a deck that the skill produced in `response`:

```go
Messages: []anthropic.MessageParam{
    anthropic.NewUserMessage(anthropic.NewTextBlock("Add a fourth slide")),
},
```

The earlier turns are missing. The corrected request restores them in order and declares the code execution tool that the first request used:

```go
Tools: []anthropic.ToolUnionParam{
    {OfCodeExecutionTool20260521: &anthropic.CodeExecutionTool20260521Param{}},
},
Messages: []anthropic.MessageParam{
    anthropic.NewUserMessage(anthropic.NewTextBlock("Create a 3-slide presentation on X")),
    response.ToParam(),
    anthropic.NewUserMessage(anthropic.NewTextBlock("Add a fourth slide")),
},
```

**Fragment C.** One case from a `block.AsAny().(type)` switch over `response.Content`:

```go
case anthropic.BashCodeExecutionToolResultBlock:
    if b.Content.Type == "code_execution_result" {
        fmt.Println(b.Content.Stdout, b.Content.ReturnCode)
    }
```

The fields are right, but the string belongs to a different block. A successful `BashCodeExecutionToolResultBlock` reports `"bash_code_execution_result"`; the shorter `"code_execution_result"` marks a readable success on `CodeExecutionToolResultBlock`. Once the comparison is corrected, `Stdout` supplies the output and `ReturnCode` the exit code, exactly as they do for a readable success on the other block.